**Decision guide: gaps in a variant manifest**

In the claude-for-manufacturing plugin (GitHub repository anthropics/claude-plugins-official), the `trade-study-report` skill scores design options from a variant manifest, a table with one row per variant. The manifest contract sets the response to each kind of gap. To degrade means to continue with a reduced result, and to block means to refuse to score the row.

**Does the row have a `source_ref`?** This field records where the row's values came from. If it is absent, the skill blocks that row. Every score has to cite its source, so a property without one cannot be scored. No other situation in the contract's missing-behavior table blocks.

**How many rows carry `analysis_results`?** If none do, the skill scores on judgment and marks the study as judgment-based. If only some do, it reports the gap for each option and never imputes a score.

**Is a value missing from `properties`?** These are model-computed values such as mass and volume. The skill reports the option as unscored on that criterion and never reads the missing value as zero.

**Is `requested_not_driving` non-empty?** This list names parameters that the engineer wanted to vary but that are not driving dimensions in the model. The skill states that part of the requested design space was not explored.

**Is `variant_count_confirmed` false?** The flag records whether the engineer approved the variant count before generation. When it is false, the skill notes that the variant set was not confirmed with the engineer.